**Q: New to Claude Tag. With "Only when @-mentioned" on, do I have to tag Claude in every follow-up message?**

Not always. That option is the reply mode `{"type": "mention_only"}`, under which Claude replies when a person @-mentions it. Two exceptions loosen the rule.

In a thread that Claude is already part of, it can reply without being mentioned. In a code channel, meaning a channel that was started from another channel, it also replies to a person's messages with no mention. So the mode isn't a guarantee that Claude stays quiet whenever it's untagged. You can set it in claude.ai or through the Claude Tag API, which is in beta and available to Claude Enterprise organizations only.